**How an outdated macOS shows up when installing Claude Code**

A Mac running a macOS version older than the Claude Code binary supports can fail in two recognizable ways. The loader may refuse the binary's load commands:

```text
dyld: cannot load 'claude-2.1.42-darwin-x64' (load command 0x80000034 is unknown)
Abort trap: 6
```

Or it may fail to find a symbol such as `_ubrk_clone` that was expected in `libicucore`. More generally, a binary that doesn't suit the macOS version or the hardware announces itself during installation as `Abort trap: 6`, `dyld: cannot load`, or `dyld: Symbol not found`.